A developer maintains a recipe-planning app that has sent its requests to the Claude API with the model ID `claude-fable-5` since the summer of 2026. While scoping a new feature, she wonders whether that model is still the one to build on.

The ID `claude-fable-5` refers to Claude Fable 5, which was released on June 9, 2026 and is now a legacy model. Legacy does not mean unavailable: Claude Fable 5 can still be called, so her existing requests have a model to go to. The current Fable model, however, is Claude Fable 5.2, and Anthropic suggests that Claude Fable 5 users consider migrating to it. For the new feature she should evaluate Claude Fable 5.2, and Anthropic publishes a migration guide covering what changes when moving from Claude Fable 5 to Claude Fable 5.2.